**I learn best from worked examples. Could someone walk me through a sample workspace response from the Claude Rate Limits API?**

Take Anthropic's example for workspace `wrkspc_01JwQvzr7rXLA5AGx3HKfFUJ`, an overrides-only response from `/v1/organizations/workspaces/{workspace_id}/rate_limits`. It has two model groups, labeled "Claude Opus 5.5" and "Claude Opus 4.x", and both carry the same two overrides:

- `requests_per_minute` is 1000, with an `org_limit` of 4000.
- `input_tokens_per_minute` is 500000, with an `org_limit` of 10000000.

The `org_limit` field holds the organization-level value for the same limiter. Neither group lists `output_tokens_per_minute`. Its absence means that the workspace has no override for output tokens and inherits the organization's value. These figures are sample values, so read your own limits from the endpoint.